**Q: Our MCP tunnel for Claude Platform only makes outbound connections, so I've left egress wide open for its containers. Is that fine?**

It's better to lock that down. Outbound-only connectivity is one of the architecture's defaults, but limiting network reach is still a recommended hardening step for MCP tunnels on Claude Platform (research preview).

Two components of the tunnel stack are covered: the proxy and cloudflared. Both should be able to reach only the destinations listed in the MCP tunnel network requirements, and nothing beyond them.

The enforcement tool depends on how you deploy. On Kubernetes, use NetworkPolicy. On Docker Compose, use host firewall rules. Either way, build the allowed set from the network requirements list and block other destinations.